An agent loop that sends only new messages each turn still has to ask for prompt caching, because Claude message threads (beta, header `message-threads-2026-08-12`) cache nothing on your behalf. One setting covers every turn without marking blocks by hand: the API finds the final cacheable block among each request's `messages` and applies the breakpoint there. The setting must appear on all requests of the thread, from the first one on, as it is a fixed field and a mismatch in fixed fields returns a 400 `thread_fingerprint_mismatch`. That setting is the top-level `cache_control`.